Someone who submits code or documentation to the Anthropic SDK for Rust is not expected to support it afterward. The choice belongs to the contributor, who can give support at no charge, charge a fee for it, or give none. This term appears in section 6 (Support and Warranties) of the project's Individual Contributor License Agreement, version 2.2, kept as CLA.md in anthropics/anthropic-sdk-rust, which reads: "You may provide support for free, for a fee, or not at all."